**Q: I was planning to branch on `mime_type` in the Claude compliance API's project document metadata, one handler for PDFs, one for Markdown and so on. Will that work?**

It won't give you anything to branch on. In the response of `GET /v1/compliance/apps/projects/documents/{document_id}/metadata` in the Claude API, `mime_type` is the MIME type of the document content, and it is always `text/plain`. That is the only value the field takes, so every project document's content is reported as plain text and a single text handler is enough. The same response also includes `filename`, which holds the document's filename, in case the name is useful to you.